Unexpectedly prefixed Deployment, Secret, and Job names on a Helm install of the MCP tunnel stack in Claude Enterprise trace back to one choice. If those names open with `<release-name>-mcp-tunnel`, the release was named without the string `mcp-tunnel`, and the commands documented for MCP tunnels miss the objects. Avoid the mismatch by including `mcp-tunnel` in the Helm release name.